"Assistant that remembers your users" is an archetype (a starter agent pattern) in the examples bank of Anthropic's launch-your-agent skill for Claude Managed Agents. It describes a customer-facing helper whose memory store accumulates each user's preferences across sessions. The pattern is taken from the `CMA_remember_user_preferences` cookbook. Two next directions are given: one memory store plus one vault, which holds credentials, for each end user, and using Dreams to consolidate.